**My Claude Code plugin declares its skill at the plugin root, and I learned that the skill gets invoked by its folder name. Is that how it still works? Also, can plugin output styles use `keep-coding-instructions`?**

The folder-name rule is outdated for skills declared like this:

```json
"skills": ["./"]
```

Claude Code 2.1.94 (April 7, 2026) changed such plugin skills to take their invocation name from the `name` field in the skill's frontmatter, replacing the directory basename. The result was a name that stays stable across install methods. On your second question, the same release added support for the `keep-coding-instructions` frontmatter field in plugin output styles.